**404 when continuing a thread after a compaction response**

*Q: My Claude message thread returned `stop_reason: "compaction"`. I continued from that response's `id` and got a 404. What happened?*

The thread's input tokens reached the trigger of your threshold compaction edit (`compact_20260112`, beta headers `message-threads-2026-08-12` and `compact-2026-01-12`). At that point the API writes a summary and stops. It stores neither that response nor the request's messages, so a continue request from that `id` returns a 404 error.

The response contains a `compaction` block and might include other blocks, such as those of server tools. Check the block's `content`: `null` means that there is no summary, so don't start a thread from it. Otherwise, create a new thread from the block. This applies on the Claude API, Claude Platform on AWS, and Claude in Microsoft Foundry.